The eligibility mark on a user profile is handled differently depending on why a platform stops zero data retention (ZDR). If `programs.efs.status` is `rejected`, the platform removes the mark and from then on treats the person or business as a customer without Enterprise Frontier Safeguards (EFS). If the status is `active` while `data_retention_exemption` stays `inactive` for more than a few minutes, the mark remains in place, because taking it off would end the customer's EFS approval.